For a non-lawyer without regular attorney access, the ip-legal `cold-start-interview` skill in Anthropic's claude-for-legal repository names the professional regulator's referral service as the fastest starting point for finding a lawyer. That means the state bar in the US, the SRA or Bar Standards Board in England & Wales, and the Law Society in Scotland, Northern Ireland, Ireland, Canada or Australia. For IP specifically, it points to the ABA IP section and state IP law associations in the US and CIPA/ITMA in the UK. Small businesses are also pointed to local law school IP clinics.